Who turned on the unified HIPAA configuration, the one that covers unified Claude, Claude Code cloud sessions and other cloud features? The Compliance API feed (`GET /v1/compliance/activities`) answers with a string value. When the organization's administrator made the change, the value is `"admin_opt_in"`. When Anthropic made it on the organization's behalf, the value is `"enabled_by_anthropic"`. A third value, `"unspecified"`, also exists. This string is the `reason` field of the activity `org_hipaa_full_configuration_enabled`.